A warehouse software company is adding a Go assistant that checks stock levels while its answer appears live on a handheld screen. The developer has the stock functions ready and wants the SDK to call them when Claude asks. He needs to know which types to pass in.

The beta streaming tool runner in the Anthropic Go SDK fits, since it builds each message and runs its tool calls. It is created with two arguments:

```go
runner := client.Beta.Messages.NewToolRunnerStreaming(tools, anthropic.BetaToolRunnerParams{BetaMessageNewParams: params, MaxIterations: 5})
```

The first, `tools`, is a `[]anthropic.BetaTool`, the list of functions that Claude can call. The second is an `anthropic.BetaToolRunnerParams` value. Its `BetaMessageNewParams` field takes `params`, the request, whose type is the beta `BetaMessageNewParams`. In this call `MaxIterations` is set to 5. With the runner built, he reads its output through `runner.AllStreaming(ctx)` and sends the text to the handheld.